Microsoft Foundry support in the Anthropic Python SDK is part of the base `anthropic` package. This sets it apart from other platform integrations, which are pip extras written in brackets, such as `anthropic[bedrock]` for Amazon Bedrock or `anthropic[aws]` for Claude Platform on AWS. For Foundry, the ordinary install command is sufficient.

```bash
pip install anthropic
```